Not every team wants Anthropic's servers to perform the lookup when Claude needs to find tools in a large catalog. The Claude API's server-side tool search tool, with types `tool_search_tool_regex_20251119` and `tool_search_tool_bm25_20251119` for Claude 4.5 and later models, is one route. The other is for the developer to write the search and run it on the client, an approach known as a custom tool search implementation.